**Q: I replaced the standard Claude Desktop package with the offline one on Windows and provisioning succeeded, but a user says the app isn't there. Did it fail? And can I test from my admin account?**

A missing app at that moment is expected. Once the offline package of Claude Desktop on third-party (3P) is provisioned, users receive the app the next time they sign in to Windows.

Your administrator account isn't the right test. Pick someone who has no administrator rights and has used Claude Desktop before. Have that person sign in and confirm three things: a conversation starts, a task starts, and earlier conversations appear in the list. If any of these checks fails, contact your Anthropic representative.